**Your pipeline created the plugin, but someone else added a version**

Having created a plugin does not make it safe to delete, because deletion in the Claude Enterprise Plugins API also destroys versions contributed by other people. Nor is an unfamiliar plugin fair game, as a member or administrator may have made it in claude.ai. A script should read every page of `GET /v1/organizations/plugins/{plugin_id}/versions` and skip automatic deletion if the plugin or any version shows a different creator or `null`. The passing condition is a `created_by` of type `api_actor` whose `api_key_id` is one of the pipeline's keys.